**Q: Does ClassDojo see a role for Claude with families who don't speak English at home?**

Yes. ClassDojo sees Claude helping to break down language barriers in two ways: real-time translation, and resources provided in families' native languages. Anthropic's ClassDojo case study calls this a critical need and gives the reason: one in five US families don't speak English at home. The case study raises the point while discussing ClassDojo's vision for the future of AI in education, framing it as a place where ClassDojo sees Claude helping.